**Q: I'm poking around the Zoom plugin for Claude. Does its iOS Meeting SDK material cover any example app types, or is it all API reference?**

It includes example app types. The partner-built Zoom plugin in Anthropic's knowledge-work-plugins GitHub repository has a Meeting SDK skill, and its iOS folder holds a high-level scenarios file at `partner-built/zoom-plugin/skills/meeting-sdk/ios/scenarios/high-level-scenarios.md`. That file describes three iOS app scenarios. The first is a telehealth client app, the second is an internal host app, and the third is a branded custom in-meeting experience. Each scenario is a short list of design points about how that kind of app joins or starts meetings and what it should handle, rather than a code sample.